**Decision guide: how batch size changes a TRES wallet upload**

Two thresholds, 100 and 200 wallets, alter what the tres-wallets-upload skill (TRES Finance plugin for Claude Code) tells Claude to do in its on-chain flow.

| Batch size | Check for wallets already in Tres | Split into chunks of 50 |
|---|---|---|
| Up to 100 | Run | No |
| 101 to 200 | Run | Yes, sent sequentially |
| Over 200 | Skipped, with a note in the preview | Yes, sent sequentially |

**The 200 threshold** governs this lookup, whose results are matched on `identifier.toLowerCase() + "|" + parentPlatform.toUpperCase()`, where `identifier` is the address and `parentPlatform` the network:

```graphql
{
  internalAccount(identifier_In: ["addr1", "addr2", ...]) {
    results { id name identifier parentPlatform }
  }
}
```

The lookup feeds the preview. Step OC-5 sets a hard gate under which nothing is shown until validation and the existing-wallet check are both complete. The preview itself is a plain-text markdown table (#, Name, Address, Network, Tags, Status), never an HTML widget, with a line reading `X new | Y already exist | Z errors` and a list of errors by row number.

**The 100 threshold** governs the write, which is the GraphQL mutation `updateBatchInternalAccounts` sent through the TRES MCP with a list of `InternalAccountInput` values. A batch of 150 wallets takes three calls in sequence, and a batch of 250 takes five.

The mutation's response has the same two parts at any size. `internalAccounts` holds each wallet's id, name, identifier, parentPlatform and status. `validationResults` pairs an `iaIdentifier` with a `validationResult` containing `issueType` and `errorMessage`. Claude passes those issues on to the user, reports the success count and any failures, and offers to retry just the wallets that failed.